The `otlpContentCapture` device key applies to a cloud Cowork session only under a condition: the session starts from Claude Desktop, and Claude Desktop sends the key's list as the session starts. Such a session follows the key together with the organization's **Content capture** checkboxes. If it starts without the list, the checkboxes alone apply. Cloud sessions started on the web or in the mobile app follow only the checkboxes. Both settings choose content for OpenTelemetry events in Cowork monitoring (Team and Enterprise plans).